API usage that pauses until the next month on Claude Models on Google Cloud (Anthropic managed) is what happens when an organization in the Start, Build, or Scale usage tier hits its monthly spend cap. Waiting isn't the only option. The organization can request higher limits to restore access sooner or lift the cap, stating that need in the use-case field of the **Request higher limits** form on the Claude Console's **Rate limits** page.